Olu manages Azure for a furniture manufacturer that already has a Claude model deployed there. Before switching Claude on in Excel for the purchasing team, he must decide whether the add-in should identify each buyer or use one secret tied to the resource.

Both are possible on the Foundry direct connection path of Claude's Office add-ins (Claude for M365), where the add-in calls the organization's Microsoft Foundry resource directly. Microsoft Foundry was formerly named Azure AI Foundry. The first option, called keyless, authenticates with each user's Microsoft Entra ID token. It needs the organization's own Entra app registration and a role for users on the resource. The second option authenticates with the resource API key. Olu finds that key in Azure Portal by opening the Foundry resource, then Keys and Endpoint, and taking KEY 1.